**Who actually turns on the sprinklers?**

Someone building a garden irrigation assistant wants Claude to start watering a zone when a user asks. He wonders whether he must upload his valve-control code to Anthropic so that Claude can run it.

He does not. On Claude Platform this is a job for custom tools, and Claude does not execute them. The work is divided like this:

1. The developer defines the tool with a name, a description and an input schema, which describes the input that the tool accepts, such as a zone and a duration.
2. Claude asks to call the tool.
3. The developer's code runs it.
4. The code returns the result to Claude.

The valve-control logic stays in his application. Claude contributes the request to call the tool, and his code is what opens the valve and reports what happened.